**A child organization missing from a combined Claude report**

If a child organization's spend isn't in a combined report, two causes are worth checking. The organization may have left the parent, in which case all of its usage is excluded, even for periods when it was linked. Or it may have HIPAA readiness enabled, which removes it with no notice in the response. The reverse also happens: a newly linked child brings its pre-joining usage into the totals. These rules apply to parent-organization reports from the beta Usage and Cost Analytics API, which cover the children linked at request time.